SEP-2575 (created 2025-06-18) calls the difficulty of load balancing the most critical issue with stateful Model Context Protocol (MCP). A client's session is coupled to the specific server instance that holds its state. A simple stateless load balancer, such as L4/L7 round-robin, therefore cannot be used: it would send one client's requests to different backend servers, and those servers would not have the correct session state.